**Q: In the `docx` library, centering and indenting are set on the paragraph rather than on the text inside it, correct?**

Correct. Layout options belong to `Paragraph`, and the text runs go in its `children` array. The docx-js.md tutorial in Anthropic's Resume Generator demo (claude-agent-sdk-demos repository) sets three such options on one paragraph:

```javascript
new Paragraph({
  alignment: AlignmentType.CENTER,
  spacing: { before: 200, after: 200 },
  indent: { left: 720, right: 720 },
  children: [
    new TextRun({ text: "Bold", bold: true })
  ]
})
```

Here `alignment: AlignmentType.CENTER` centers the paragraph, `spacing` sets the space `before` and `after` it, and `indent` sets the `left` and `right` indentation. Character formatting such as `bold: true` is passed to each `TextRun`, the object that holds a piece of text.